"I can log in to the server, so why doesn't it work?" a game developer asks his administrator. His SSH remote session in Claude Desktop connects, then stops with `Couldn't install Claude Code on <host>`, and the title alone gives the administrator little to act on.

A working connection is only the first stage. After SSH connects, Claude Desktop has to place and start two programs on the host: the remote server and the engine. When either step fails, the cause is found under **View details** on the error card. The administrator matches the code in square brackets, such as `[ENOSPC]` or `[SFTP_UNAVAILABLE]`, or the start of the message, such as `Unsupported remote platform`.

Causes that have no card of their own appear under `Couldn't copy Claude Code to <host>` or `Couldn't install Claude Code on <host>`, so those two titles cover several different problems.